A logistics company generates long quarterly operations reports with Claude on Amazon Bedrock. Its service calls bedrock-runtime through Converse, and the reports sometimes stop mid-paragraph. The developer wants a follow-up request to carry on from the cut.

The fitting feature is Resumable Messages, a beta that pauses a long response, returns a resumption token and lets a later request finish the turn. Two Bedrock restrictions decide whether it applies here.

The first concerns the operation. On Amazon Bedrock (bedrock-runtime), Resumable Messages works through InvokeModel only, and Converse doesn't support it. The developer has to move the report calls from Converse to InvokeModel to resume on that platform.

The second concerns location. Resumable Messages is not available in AWS GovCloud, on either Amazon Bedrock or Amazon Bedrock (bedrock-runtime). A deployment there can't use the feature, even through InvokeModel.